**Claude models with no `eu`, `jp` or `au` prefix on Bedrock**

Six Claude models on Amazon Bedrock lack the `eu`, `jp` and `au` routing prefixes for their inference profile IDs. Five of them offer a choice between `global` and `us`: Claude Fable 5.1 (`anthropic.claude-fable-5-1`), Claude Fable 5 (`anthropic.claude-fable-5`), Claude Mythos 5.1 (`anthropic.claude-mythos-5-1`), Claude Sonnet 5.6 (`anthropic.claude-sonnet-5-6`) and Claude Opus 5.6 (`anthropic.claude-opus-5-6`). The sixth has no `global` option either, which leaves `us`. That model is Claude Opus 4.1, now deprecated, with base ID `anthropic.claude-opus-4-1-20250805-v1:0`.